**Q: So a growth-pulse report could tell me to leave something alone, and that counts as one of the three actions?**

That's correct. The output template for the growth-pulse skill in Anthropic's Small Business plugin treats a deliberate "don't do anything yet" as a real recommendation. Its made-up worked example uses one as the third action: "Hold paid-social spend where it is." In that example the ads are performing well, with cost per lead down to USD 18 from USD 31, yet the advice is not to scale yet. One more month of data would show whether USD 18 per lead holds at higher volume.